Late on a Friday, Gareth finishes changing the deployment files for a scheduled legal workflow in his fork of Anthropic's Claude for Legal repository. He wants to test his work before he pushes it.

The repository tells contributors to validate cookbooks before pushing. These are the managed-agent cookbooks, kept under `managed-agent-cookbooks/<name>/`, which provide headless deployment for scheduled workflows such as the renewal watcher and docket watcher. Gareth runs:

```
bash scripts/test-cookbooks.sh
```

The script does two things. It dry-runs every managed-agent cookbook, so the run covers the whole set and not only the one he edited. It also lints orchestrator tool scope. Gareth runs it first and pushes afterward, which is the order the repository's contribution guidance sets.